# Launch checklist before marking your first EFS customer

Work through these items before your platform marks a customer for Enterprise Frontier Safeguards (EFS) on Claude Platform. Each customer's status lives in `programs.efs` on their user profile, and the `user_profile.program_status_updated` webhook event signals a possible change.

- [ ] **The webhook endpoint is registered and enabled.** No event comes for a change that happens before registration or during a period when the endpoint is disabled.
- [ ] **A scheduled check exists.** It backs up the webhook for the gaps above and for any change whose last delivery retry fails.
- [ ] **Nothing waits on an event for `pending`.** Marking a customer moves their status to `pending` silently, so only a check of the profile shows it.
- [ ] **Declines and deletions are handled by the scheduled check.** Anthropic sends no event when a user profile that lacks EFS approval is declined, and none when a user profile is deleted.
- [ ] **The onboarding screen tolerates a short delay.** Once Anthropic approves a customer you marked, `data_retention_exemption`, `cmek`, `storage`, and `human_review_exemption` normally all turn `active` within seconds, but a few minutes is possible.
- [ ] **Features are read one by one.** A single feature can drop to `inactive` while `programs.efs.status` (`Programs.Efs.Status` in C# and Go) still says `active`, so the overall value can't stand in for the four feature values.
- [ ] **No code reads `programs.edc` for this purpose.** That field reports Enterprise Data Controls, a program that a platform can't offer to its customers. The field to track is `programs.efs`.